Olu, a DevOps engineer, is moving a bulk ticket-classification job to Claude Platform on AWS. His build runner has an AWS access key ID, secret access key and session token, and he is about to write request-signing code by hand.

Curl can do the signing. To create a Message Batch (many Messages API requests in one submission) on Claude Platform on AWS, the call authenticates with AWS SigV4 signing. These options replace the `Authorization: Bearer $ANTHROPIC_API_KEY` header used on the Claude API:

```bash
--aws-sigv4 "aws:amz:$AWS_REGION:aws-external-anthropic" \
--user "$AWS_ACCESS_KEY_ID:$AWS_SECRET_ACCESS_KEY" \
-H "x-amz-security-token: $AWS_SESSION_TOKEN"
```

The key ID and secret go in `--user`, joined by a colon, and the session token goes in its own header. Olu posts to `https://aws-external-anthropic.$AWS_REGION.api.aws/v1/messages/batches` and also sends `anthropic-version: 2026-10-21` and `anthropic-workspace-id: $ANTHROPIC_AWS_WORKSPACE_ID`.